**Statefulness in MCP elicitation**

Elicitation in the Model Context Protocol (MCP), specification version 2026-07-28, lets a server request information from a user through the client. With the multi round-trip requests mechanism, in which the client retries the original request with the user's response, elicitation does not require the server to maintain state about users. Two requirements apply once a server does store state. It MUST securely associate that state with individual users, following the guidelines in the MCP security best practices document, and the state storage MUST be protected against unauthorized access.